# Lecture notes: four boundaries of Enterprise Frontier Safeguards

Enterprise Frontier Safeguards (EFS) is easiest to remember through four questions: who, which models, from when, and which data is barred.

**Who.** EFS is in beta and open to eligible organizations. For them it is Zero Data Retention (ZDR) with Claude's most capable models. It counts as ZDR because Sealed Safety Data is written to storage that the organization owns. That storage is one of two parts of EFS. The other part is review of Safety Cases, carried out by people at the organization.

**Which models.** The boundary on Claude Platform is the workspace and not the model. After EFS is enabled in a workspace, it governs each request made there, including requests to models that don't require data retention. A single workspace can't put some models under EFS and leave others out. An organization that wants EFS on only a portion of its traffic uses separate workspaces and picks between them by API key or workspace ID.

**From when.** EFS is not retroactive. It applies from the time the setup takes effect, and traffic from before that time is outside it. Data written earlier is not moved. It stays in the place where it was written until it expires.

**Which data is barred.** Protected health information (PHI) must not go to a workspace that uses EFS. EFS is not a HIPAA-eligible service, and a Business Associate Agreement (BAA) with Anthropic does not cover it.

**Exercise.** A workspace enables EFS and then calls a model that has no data retention requirement through the Messages API. Is that request under EFS? Yes, because every request to every model in that workspace is.